Day-to-day pipeline upkeep includes adding a new deal, looking up an existing one, recording a phone call, and keeping tasks in order. Claude users can do each of these for Apollo, a B2B sales platform: creating and searching deals, logging phone calls, and managing tasks. The marketplace connector that offers these pipeline actions is named Apollo.io.